**Q: How do I actually revoke Anthropic's access to the S3 bucket we used for Enterprise Frontier Safeguards?**

Remove the bucket's IAM roles, using whichever tool created them:

- **CloudFormation:** delete the bucket's stack.
- **Terraform:** run the removal command from the header of the bucket's Terraform file.
- **Your own tooling:** delete that bucket's IAM roles yourself.

This is the final step of retiring customer-owned storage in Enterprise Frontier Safeguards (EFS, in beta). Before it, take the bucket off every workspace, and wait until the delete of its storage destination finishes or your Anthropic account team tells you to go ahead.